**Which SDK workers produce tool spans?**

*Choosing a language for a Managed Agents self-hosted worker. OpenTelemetry for tool calls is a must.*

Python, TypeScript and Go. The environment worker in those three SDKs (`EnvironmentWorker`, the loop that polls for work and executes tools) emits OpenTelemetry tool spans from inside its own process.

Don't count on the API to fill the gap: it emits no tool spans for tools that your self-hosted sandbox runs, so the worker is where this tracing comes from. To get the spans, register a tracer provider in the worker's process and let the sandbox reach your backend. Tool spans then arrive under one `anthropic.environment.work` span per work item.